A response with no `tool_use` block is a real possibility on Claude Opus 5.6, and application code has to handle it. The model doesn't support forced tool use, so it may choose not to call a tool the app expected. To encourage the call, the prompt spells out when the tool applies, and the request uses strict tool use or structured outputs. The `tool_choice` type for this setup is `auto`.